**Q: Our team already has its own style for naming rollup rules in TRES Finance. Will the plugin's suggestions follow it?**

Matching your convention is the first step. The `tres-rollup-rules` skill in the TRES Finance plugin for Claude Code has Claude study the names of the organization's Active and Pending rules and infer the pattern: the separator, field order, casing, and how direction, fees and interval are denoted. New rules are named the same way so that they sit naturally alongside the existing ones.

Names are to be human-readable and unique within the proposal set. The same name must appear in the HTML report, the proposal table and the `name` field of the create mutation.